The `Err()` method on a stream from `client.Messages.NewStreaming` is where the Claude API Go SDK exposes streaming errors. Its place is after the `for stream.Next()` loop has ended, in a short `if` statement that compares the result with `nil`. What happens inside that `if` is up to the program; the sample here exits through `log.Fatal`.

```go
stream := client.Messages.NewStreaming(ctx, params)
defer stream.Close()

for stream.Next() {
    event := stream.Current()
    _ = event // handle the event
}
if err := stream.Err(); err != nil {
    log.Fatal(err)
}
```